Lena manages a cloud proxy for an engineering firm that limits Claude access to approved network addresses and signs in with Claude accounts. Her quick plan is to paste the proxy vendor's whole outbound range into the approved list so that Claude can work between Office programs.

The feature is work across apps in the Claude for M365 add-in, and its bridge domain is `bridge.claudeusercontent.com`. With IP allowlisting enabled for Claude, Lena should route that domain through the same proxy egress as `claude.ai` and `api.anthropic.com`, for example by placing it in the same Zscaler app segment or Netskope steering policy. If she cannot, she may add the egress address her proxy uses for that domain to the Claude IP allowlist, but only when the address is dedicated to her firm. A shared proxy egress range also admits the proxy vendor's other customers.